**The `tools` array and preserved thinking**

`tools` is part of what a `thinking` block's `signature` records on Claude API models with preserved thinking, including Claude Fable 5.2, Opus 5.5+ and Claude Haiku 5.5. If the array is built from live state, such as connected MCP servers, plugins, permissions or a feature flag, it can differ between request 1 and request 2 of a conversation. Tool descriptions or schemas rendered with dynamic content cause the same drift. Either difference can invalidate replayed thinking blocks. The order of tools in the array is ignored, because tools are compared as a name-keyed set.